Upgrade or escalate? A maintainer of a knitting-pattern store faces that choice when `axt-verify`, Anthropic's verifier for Claude Platform's Access Transparency log (beta), rejects a checkpoint's signature. It prints the 8-hex-digit key hash of every signature on the checkpoint, plus that of the trusted key whose signature is missing or invalid. Look each up in Anthropic's published key fingerprints.

Find the ECDSA key listed as signing on the run date. On a planned rotation's switch date, use whichever of the old or new key the checkpoint names. If the checkpoint has that key's hash and `axt-verify` trusts a different ECDSA key, install the release carrying the signing key.

Every other case, an unlisted hash included, is a security finding. Checkpoints signed from February 5, 2027 also have the ML-DSA-65 key's hash, which never explains the failure unless your release has that key built in.